The `upstream.allowed_ips` value is the primary defense that the MCP tunnel proxy has against SSRF (server-side request forgery). In a deployment of MCP tunnels on Claude Platform, which are in research preview, it should be restricted to the smallest CIDR ranges that still cover the MCP servers behind the tunnel. Any range wider than those servers need should be narrowed.